**Preparing partial output for another model**

An inventory agent on claude-opus-5-5 was refused after writing some text and requesting a stock lookup that never ran. The developer plans to paste the whole response into a retry on a different model.

Fallback credit (beta `fallback-credit-2026-07-01`, Claude API) supports this. When the refusal's credit token can continue the response, `content` holds only the model's output, and the explanation sits in `stop_details.explanation`, so there is no refusal message to cut out. Before sending `content` back, make three changes in this order:

1. Leave out each client `tool_use` block that has no `tool_result`, such as the unfinished stock lookup.
2. Leave out a `fallback` block from an earlier server-side fallback. To keep it in place, send a `server-side-fallback` beta, which the block needs.
3. If the last block is `text`, strip its trailing whitespace.